To get Transcripts and Safety Cases when your current Amazon S3 bucket can't take them, replace the bucket. Under Enterprise Frontier Safeguards (in beta), choose the new one for **Safety Case and Transcript storage** and also for **Sealed Safety Data storage**, and only then save; customers on Claude Platform on AWS should consult their Anthropic account team first. Repeated saves won't succeed, and applying the setup file to the existing bucket is not allowed as a fix. The buckets affected are those whose roles have fixed names, like `anthropic-efs-ingest`.